Farida, a computer-science student, is building a live captioning project for her club's Zoom meetings. Zoom's webhook has given her two WebSocket addresses, and she is unsure which to open first and what to send on each.

The RTMS bot guide in the partner-built Zoom plugin, part of Anthropic's anthropics/knowledge-work-plugins repository, gives the sequence for RTMS (Real-Time Media Streams). The signaling WebSocket comes first. The bot generates an HMAC-SHA256 signature, sends a handshake message and receives a session confirmation.

The media WebSocket comes second. There the bot subscribes to the streams, which are audio, video, transcription, share and chat, and it sends keep-alive pings. These are steps 3 and 4 of the guide's six-step flow. The first connection handles the handshake, and the second carries the subscriptions whose data the bot then processes. Farida's captions would draw on the transcription stream.